**We reissued the proxy cert from a new internal CA. Dates are good, the wildcard name is right, yet the Claude Platform MCP tunnel proxy reports `tls handshake failed`. Ideas?**

Check whether the new CA is registered. For MCP tunnels on Claude Platform (research preview), the CA that signed the proxy's server certificate must be registered with Anthropic for that specific tunnel. The log entry means Anthropic rejected your certificate during inner TLS, the TLS session between Anthropic and the proxy. You've covered two of the three checks, expiry and a Subject Alternative Name matching `*.<tunnel-domain>`. The third is registration: confirm that the CA registered for this tunnel is the one that actually signed the certificate now in use.